`MessageCreateParams`, `Model`, `Message`, `StopReason` and the classes whose names start with `StructuredMessage` all share one home in the Claude API Java SDK: `com.anthropic.models.messages`. That package holds the request and response types for non-beta calls, the ones made through `client.messages()`.

```java
import com.anthropic.models.messages.Message;
import com.anthropic.models.messages.MessageCreateParams;
import com.anthropic.models.messages.Model;
import com.anthropic.models.messages.StopReason;
```

A second class named `MessageCreateParams` exists in the beta package, so the import above fits only the non-beta path.